A build engineer's script runs an agent to fix failing tests and then posts a summary to the team channel. Whenever the agent reaches its turn cap, the script dies with `Reached maximum number of turns` and the summary never goes out. He suspects a bug.

The behavior is intentional in the Claude Agent SDK. When a single-shot `query()` call ends on an error result, it first yields the final result message and then raises an error that includes the failure text. The underlying Claude Code process also exits with a nonzero code.

To continue past the failure, he wraps the loop over `query()` in a try block. Because the result message is yielded before the raise, he can save its `subtype` and `session_id` inside the loop, catch the error and then post the summary.